Mei leads a small quantitative research group with years of in-house code and its own naming habits. Published scores tell her little about how an AI agent would cope inside that codebase.

The hedge fund Walleye Capital faced the same limit, as Anthropic's article "How to evaluate new models" describes. Frank Corrao, Head of Central Equity Quant Research Engineering at Walleye Capital, said: "Public benchmarks can't tell us much here, because they don't run against our data, our code, or our conventions." Walleye builds its evals, its own tests of models, on the same kind of tasks its researchers work on and in the same environment they use. Tasks range from routine data analysis to alpha modeling and portfolio optimization. The agent works in a real checkout of Walleye's code, with access to real market data. Mei could test candidate models inside her own code the same way.